# Quickstart run and development run of the Anthropic Computer Use Demo, compared

The Anthropic Computer Use Demo (`computer-use-demo` in the anthropics/claude-quickstarts repository) documents a quickstart `docker run` command for using the Claude API and another command for development. They have most options in common.

| Option | Claude API quickstart | Development |
|---|---|---|
| `-e ANTHROPIC_API_KEY=$ANTHROPIC_API_KEY` | Yes | Yes |
| `-v $HOME/.anthropic:/home/computeruse/.anthropic` | Yes | Yes |
| `-p` for ports 5900, 8501, 6080 and 8080 | Yes | Yes |
| `-it` | Yes | Yes |
| `-v $(pwd)/computer_use_demo:/home/computeruse/computer_use_demo/` | No | Yes |

**What the two share.** Each command follows `export ANTHROPIC_API_KEY=%your_api_key%` and passes that variable into the container. Each also mounts the `.anthropic` directory, where the container stores settings such as the API key and custom system prompt, so that those settings persist between runs. The published ports are the same as well: 8080 serves the combined chat and desktop interface, 8501 the Streamlit interface alone, 6080 the desktop view alone (at `/vnc.html`), and 5900 direct connections from VNC clients.

**What development adds.** One extra volume mount places the local Python module inside the container:

```bash
-v $(pwd)/computer_use_demo:/home/computeruse/computer_use_demo/
```

The path before the colon is the `computer_use_demo` directory under the host's current working directory, and the path after it is where that directory appears in the container. With this mount in place, a developer edits files from the host.

**How Streamlit fits in.** The demo uses a Streamlit app for interacting with its agent loop. That app comes with auto reloading already configured, and the development setup pairs it with the mount of the repo for host-side editing.